A marketing agency's staff rely on add-ons, saved routines, and slide decks in Claude Desktop. The operations lead plans to move everyone to the Enterprise Admin Console this week and tidy up feature settings afterward.

That order would leave items behind. During migration, Claude Desktop skips uploaded plugins, saved skills, or scheduled tasks if the organization has turned off that feature. It also skips optional plugins that the organization doesn't offer yet. Changing those settings later doesn't migrate the skipped items.

Before users sign in, he should review the settings under **Organization settings > Desktop 3P**:

* Make sure the plugin, skill, and scheduled task features that staff use aren't turned off.
* Add the agency's marketplaces on the **Plugins** page.
* Turn on Design and Slides, since users have designs and slide decks.